**My `~/.claude/CLAUDE.md` imports files from outside the project, yet Claude Code never asked for approval. Is the check broken?**

No, that's intended. The approval dialog for external imports, meaning `@` imports that resolve outside the working directory, guards against files other people commit to a shared project. User-scope memory files, such as `~/.claude/CLAUDE.md` and the files in `~/.claude/rules/`, are ones you wrote yourself. Claude Code therefore loads what they import without showing the dialog, and it trusts them as it does the rest of your personal configuration.

One exception applies: this no-dialog loading of user-scope imports doesn't hold in Cowork sessions on your desktop.